Every quarter brings another earnings report and the same sequence of steps for updating a financial model. To have the next round begin one click in, an analyst can keep the version that worked. In Claude Cowork this is done by saving the conversation as a skill, a step to take after the post-earnings conversation is producing the results the analyst wants.